**Rate limits for tool calls inside a script**

*If Claude loops over 20 records in one script, that's a single call as far as rate limits go, right?*

It counts as 20. On the Claude API, programmatic tool calling lets Claude run code in a code execution container (tool version `code_execution_20260120` or later) that invokes your tools, often many times in one execution. Those calls fall under the same rate limits as regular tool calls, and every call issued from code execution is counted separately toward them. Grouping the lookups in one script reduces model round trips and tokens, but it doesn't merge the calls for rate-limit purposes.